**Q: Our hand-written database connection strings have worked for months. Why re-check them before moving self-hosted Claude Managed Agents off 0.17.0?**

Working on the old release doesn't guarantee that they work for the upgrade. Some connection string forms stop the migration, which is the database schema change in the upgrade, or stop the server itself. For an upgrade from 0.17.0 or earlier, check them if you wrote the strings yourself or if you use a connection pooler.

One pooler case carries an extra step on the way to 0.20.0. With PgBouncer in transaction mode, including Azure's built-in one, change how your servers connect before you upgrade, or sessions can end permanently.